**The `ttlMs` field of an MCP task**

`ttlMs` reports to Claude Code how long a Model Context Protocol (MCP) server keeps a task, in milliseconds. The clock starts when the task is created, not when it finishes. The value to send is therefore the longest run time added to the time the result is retained. A job of 30 minutes whose result is kept for one hour gives 90 minutes in total, written as `5400000`. A server that keeps its tasks with no time limit sends `null`.

```json
{ "ttlMs": 5400000 }
```